**Q: I'm a new admin on Claude Enterprise. Do I have to open a request with Anthropic to get an IP allowlist configured or changed?**

No. Anthropic said on November 5, 2026 that Claude Enterprise admins can manage their own IP allowlist without going through Anthropic. They do it the same self-serve way that organizations set one up in the Claude Console. An IP allowlist is a list of permitted network addresses; requests to covered services from addresses not on it are refused. Keep in mind that IP allowlists were announced as a beta feature, and that applies to Claude Enterprise admins managing their own as well.